**Someone may have left a working token inside a plugin. Is there a scan reason for that? What else covers damage to a member's setup?**

Yes. The Claude Enterprise Plugins API uses the `content_scan.reason` value `credential_exposure` for a plugin that contains live credentials or collects credentials or tokens from the member's environment. Related values for `warn` and `fail` results are:

- `guardrail_tampering`: weakens the member's safeguards, such as by pre-approving every permission prompt.
- `system_prompt_spoofing`: imitates or attempts to replace Claude's system instructions.
- `destructive_persistence`: can delete or corrupt the member's files, or install programs that remain after the plugin.
- `unanalyzable_binary`: includes a compiled or unreadable program, so the scan could not verify its behavior.

`reason` names only the main concern. The `ce-plugins-2026-09-01` beta returns hyphenated spellings.